**I'm fairly new to security research and have been reading through Anthropic's claude-tag-plugins repo, the one with plugins that hook @claude up to SaaS tools. My impression is that Anthropic welcomes people who look for flaws and report them honestly. Do I have that right?**

Yes, that matches the stated position. The security policy of the anthropics/claude-tag-plugins repository, kept in its SECURITY.md file, says: "The security of our systems and user data is Anthropic's top priority." It goes on to say that Anthropic appreciates "the work of security researchers acting in good faith in identifying and reporting potential vulnerabilities." The appreciation is addressed to researchers who act in good faith, and it covers both finding potential vulnerabilities and reporting them. The policy asks that validated vulnerabilities be reported through HackerOne's submission form.